Which bucket, region, key and roles belong to a stack, and which version of the file built it? The Enterprise Frontier Safeguards (EFS) CloudFormation template for a Claude Platform customer's S3 bucket answers through its outputs. Seven hold role ARNs: `IngestRoleArn`, `ReadRoleArn`, `MaintenanceRoleArn`, `MediaErasureRoleArn`, `VerifyRoleArn`, `TranscriptsRoleArn` and `ReviewRoleArn`. The bucket is under `BucketName`, the region of bucket and key under `BucketRegion`, and the bucket's KMS key under `KeyArn`. The file's version, the string `"2"`, comes from `TemplateVersion`.

```yaml
TemplateVersion:
  Description: The version of this file.
  Value: "2"
```